P0, P1 and P2 stand for Must-Have, Nice-to-Have and Future Considerations in the product requirements document format of Anthropic's product-management plugin, and requirements at every level carry acceptance criteria. Success metrics in the same format are divided by how fast they move: leading indicators change quickly, while lagging indicators change over time, and specific targets are expected. Both conventions are defined in the write-spec skill.